**Showing shell commands before they run**

Sofia administers build servers and wants an approval card for each command her maintenance agent proposes. The card should show the command, its purpose, and whether it runs in the background or asks to turn off the sandbox. She doesn't know which fields to expect.

Those calls come from the built-in `Bash` tool in the TypeScript Agent SDK, which executes Bash commands with optional timeout and background execution. Its `BashInput` type requires only `command`. The optional fields are `timeout` (in milliseconds), `description`, `run_in_background` and `dangerouslyDisableSandbox`, so her card has to cope when they are absent.

```typescript
import type { BashInput } from "@anthropic-ai/claude-agent-sdk/sdk-tools";

function card(input: BashInput) {
  return {
    command: input.command,
    purpose: input.description ?? "(none given)",
    timeoutMs: input.timeout,
    background: input.run_in_background === true,
    sandboxOff: input.dangerouslyDisableSandbox === true,
  };
}
```